The Zoom Cobrowse SDK is a feature of the Zoom Video SDK and is not a separate product. The zoom-cobrowse-sdk skill in the partner-built Zoom plugin lists three account requirements for using it. The first is a Zoom Workplace account with SDK Universal Credit. The second is a Video SDK App created in Zoom Marketplace. The third is a set of Cobrowse SDK credentials taken from that app's Cobrowse tab.